**Design Note: An Order-Status Tool for a Shop Assistant**

This note records three decisions for a support assistant built on tool use in the Claude API. In tool use, the application declares tools, Claude requests a call with input values, and the application runs the tool and returns the outcome.

**Naming and description.** The first draft called the tool `orders`, described as "Order info." That name has the same weakness as `weather` when compared with `get_current_weather`: it points at a subject without saying what the tool does. We renamed it `get_order_status`. The description now reads: "Look up the shipping status of one order by its order number. Call this when the customer asks where an order is or whether it has shipped." The added detail is deliberate, since descriptions are something Claude leans on heavily to know when and how a tool should be used.

**Validation.** No lookup runs until the application has checked the input that Claude produced. The rule applies to every call, with no exceptions. For this tool, the handler confirms that an order number is present and that it matches the shop's format.

**Failures.** When validation or the lookup fails, the handler does not crash or return an empty value. It sends back a message that explains the problem, such as "No order found with that number; ask the customer to confirm it." Informative errors of this kind give Claude the means to adapt, here by requesting a corrected number from the customer.